`Chat conversation not found: 'claude_chat_...'` is a 404 `not_found_error` from the Claude Compliance API, meaning the chat ID in the path matches no readable chat. An earlier Compliance API call may have hard-deleted it, the organization's retention policy may have removed it, or it may belong to an organization the key cannot read. Check the ID against a recent `claude_chat_created` or `claude_chat_viewed` activity in the Activity Feed. A recent activity plus a failing read means the chat is hard-deleted or outside the key's scope.

```text
Chat conversation not found: 'claude_chat_01H5CWunD7RpVJ5bHa8RCkja'
```